An auction house drafts lot descriptions with Claude. Anthropic has flagged one of its messages, and the developer is about to search two systems separately: one for the prompt text and another for whichever account sent it.

One read from the Safety Cases API, a beta part of the Compliance API, answers both questions. A Safety Case is a record that Anthropic sends to an organization, listing flagged messages in `transcripts`. Reading a listed message by its `item_id` returns an object whose `type` is `compliance_review_item`. The stored request and response sit in `details.content`, and the sender that Anthropic recorded sits in `actor`, which is `null` if none was recorded.

The same object carries `item_id`, `organization_id`, `workspace_id`, `user_profile_id`, `created_at`, `content_expires_at`, and `read_reason`. The developer can see the workspace involved and the content's expiry time without a second request.